**Metadata fields for workload authorization grants**

`issuer`, `grant_types_supported`, `token_endpoint`, `resource`, and `authorization_servers` are split across two documents when a self-hosted Claude Managed Agents deployment trades workload authorization grants (signed JWTs) for tokens. The authorization server's metadata holds the exact `issuer`, the JWT bearer grant type in `grant_types_supported`, and an `https` `token_endpoint` with no query. If that endpoint is on a private address, it must share the issuer URL's host. The MCP server's metadata sets `resource` to the URL that agents call and lists the exact issuer URL in `authorization_servers`.